**Q: Our cutting data table has gaps. One material is missing entirely and there's no row for reamers. What does quote-build do?**

A: The feature path in Claude for Manufacturing's quote-build skill handles those gaps differently. With no cutting data for the material, it cannot compute a cut time, so that operation's run falls to rung 4 (first principles, the lowest rung) unless the estimator enters cutting data, which makes the basis `estimator_entered`. With no row for a tool class, such as a reamer or a chamfer mill, it times that element on the nearest row the table does have, says which row and that it is a stand-in, and marks the element rung 4. It never uses a handbook SFM or a "typical" feed, which it calls "a rate the model invented, with a unit."